Resending `POST /v1/organizations/users/{user_id}/sign_out`, the beta Admin API sign-out for Claude Enterprise members, is necessary when the person was partway through signing in. Such a sign-in can finish during the request or as late as 5 minutes after it. Check the audit log export or the Activity Feed, and send the request again if either shows a sign-in after the first request. Sign-ins to apps such as Claude Code don't appear in those records, so for them send it again after 5 minutes.